Minutes after a deploy, the on-call engineer for a board-game rules helper sees something odd. The app sends the same thick rulebook to Claude Opus 4.6 on every Claude API call and normally reuses it from the prompt cache, yet the first request on the new build got no cache hit. The rulebook text is identical. The deploy changed only these Python arguments:

```python
# before
thinking={"type": "enabled", "budget_tokens": 10000},

# after
thinking={"type": "adaptive"},
output_config={"effort": "high"},
```

This miss is expected. The deploy moved the app from extended thinking, which uses a fixed token budget, to adaptive thinking, where effort sets the depth. Thinking settings count as part of the cached prompt, so the first request after the switch can't match what was cached earlier. Reverting wouldn't avoid a miss: restoring the budget on Claude Opus 4.6 or Claude Sonnet 4.6 makes the next request miss the cache too.